**Revoke** is the action in a token's three-dot menu on a Claude Enterprise MCP tunnel's page, and an Owner uses it on a leaked token. The token is listed under **Setup tokens** or **Connect tokens**, where its partial **Token** value identifies it. Revoking a connect token has a cost: every cluster or host using it disconnects and stays disconnected until it receives a new one.